**How to Write Environment Notes into a SKILL.md File**

Every Agent Skill has a `SKILL.md` file that holds its name, description and instructions for Claude. Because the runtime depends on the product surface, an author who targets claude.ai, the Claude API and Claude Code should plan for each one. These steps use a Skill that formats citations.

1. **Mark every step that needs the network or a package.** Here, one step looks up missing publication details online.
2. **Check the Claude API.** Skills there have no internet access and cannot make external API calls. Nothing can be installed during execution, and only pre-configured dependencies exist. The lookup will never work.
3. **Check claude.ai.** Network access may be full, partial or absent, as set by the user or an admin. The lookup may or may not succeed.
4. **Check Claude Code.** The Skill has the same network reach as any other program on the user's computer, so the lookup can run. Packages should be installed locally only; global installation is discouraged because it can interfere with the user's machine.
5. **Write instructions that survive all three cases.**

```markdown
---
name: citation-formatter
description: Formats reference lists. Use when the user asks to clean up citations.
---

# Citation Formatter

## Instructions
1. Format each citation from the details the user supplied.
2. If network access is available, look up missing details.
   Otherwise, list the missing fields for the user.
3. Never install packages globally.
```

A caution applies to step 2 of those instructions: content fetched from external URLs might contain malicious instructions, so Skills that fetch data carry particular risk.